**What terms govern Enterprise Frontier Safeguards while it's in beta? And is it strictly for internal use, or could we make it available to our customers?**

The beta of Enterprise Frontier Safeguards (EFS), Zero Data Retention for eligible organizations using Claude's most capable models, is available under your agreement with Anthropic. Examples of such terms are the Internal use only terms, the Commercial Terms of Service (anthropic.com/legal/commercial-terms), and the Service Specific Terms (anthropic.com/legal/service-specific-terms).

Offering EFS to your own customers has a path of its own. It is separate from the steps for your organization's own use on Claude Platform, where an Organization Admin accepts the terms on the Claude Console's Programs page once Anthropic confirms eligibility.